**New to this. To get structured data via tools from Claude on Amazon Bedrock, do I define a tool and also tell Claude to "reply in JSON"?**

No, the tool takes the place of the formatting instruction. Rather than asking Claude to format its response as JSON, you create a tool whose input parameters match the exact structure of the data you want. Claude then "calls" that tool, and the arguments it fills in are your extracted data.

For instance, a tool for analyzing a financial statement might require an integer `balance` and an array `key_insights`. When Claude calls it, those two fields arrive populated in the tool call arguments. The tool's schema serves as a template for the output, and the call itself carries the result.